**`client.beta.organization.external_storage` (Anthropic Python SDK, beta)**

`client.beta.organization.external_storage` is the beta resource for an organization's external storage. Its `create(**params)` method sends POST /v1/organizations/external_storage. `retrieve(external_storage_id)` sends GET /v1/organizations/external_storage/{external_storage_id}, and `update(external_storage_id, **params)` sends POST to that ID path. All three return a `BetaExternalStorage` object. `list(**params)` sends GET /v1/organizations/external_storage and returns `SyncPageCursor[BetaExternalStorage]`.

```python
# client: an SDK client; params: request parameters
storage = client.beta.organization.external_storage
storage.create(**params)
storage.retrieve(external_storage_id)
storage.update(external_storage_id, **params)
storage.list()
```